**Do I restart for every shader tweak? And how do I disable the mod?**

*Just started a shader-backdrop mod for Claude Code in `~/.claude/skills/glow/`. Iterating feels slow if I need a fresh session each edit.*

You don't need one. A mod saved under `~/.claude/skills/` loads when a session starts, and once it's loaded, saving a file such as `glow.ts` or `register.js` reloads the mod in the session that's already running. When an edit hasn't appeared after a few seconds, send a message to load it.

Turning the mod off does take a new session: move the `glow` directory out of `~/.claude/skills/`, then start a new one. Shader backdrops show in the Desktop app's Code tab, with Claude Code v2.1.326 or later.